Jeff Rubin of Syracuse University held that the debate over AI in education overlooks teachers. In Anthropic's customer Q&A on the university's rollout of Claude, the Senior Vice President and Chief Digital Officer said people are so focused on the students that they forget something else: "we've got to educate the educators." He made the remark while answering a question about concerns that AI is used for cheating.